**Getting back to the pairing dialog after disconnecting the last workspace**

Once disconnected from Claude Tag, a Slack workspace no longer shows under **Connected workspaces**. Pairing it again takes a fresh code from `@Claude connect`, redeemed in the pairing dialog. If that workspace was the only one connected, the top of Claude Tag admin settings reports the disconnection from Slack and offers a way into the dialog: the **Reconnect** button.